**Case study: following one customer through Sign in with Claude**

Priya already has an account on a project-tracking site that has just adopted Sign in with Claude, a beta service.

**Starting the link.** While logged in, she opens a form showing her account's verified email address, so she can see which account is about to be linked. The form submits by `POST`, carries a cross-site request forgery token tied to her session, and can't be framed by other sites. It also contains her account's ID. The server continues only because that ID matches the account logged in to her browser's session, and it records the session's account ID together with `state`, `nonce` and the code verifier.

**Finishing the link.** When the callback arrives, the server confirms that the recorded account is still logged in before it exchanges the code. Had she logged out or switched accounts, she would have seen an error page and no exchange would have happened. The server performs no email lookup. It writes the ID token's `sub`, her identifier for this app, onto her account, having found that no other account holds it; otherwise it would have shown an error. Either way, it deletes the four recorded values to prevent reuse.

**Keeping a fallback.** The site retains her original login method. Each account should have an alternative, because some people in Claude Enterprise organizations can't sign in with Claude even after having signed up that way.

**Losing access.** Later, Priya deletes her Claude account. Anthropic sends the site no notice, and signing in with Claude stops working for her. The site's developers choose how to treat her account in their product, and she logs in with her original method.